The offering a project runs on determines its SDK client for Claude. A project on Amazon Bedrock `bedrock-runtime` can choose between the Bedrock SDK and `AnthropicBedrock`. A project on Amazon Bedrock `bedrock-mantle` needs `AnthropicBedrockMantle`. A project on Claude Platform on AWS, the Anthropic-operated offering billed through AWS Marketplace, uses a client that is in beta, named `AnthropicAWS`.